The Loopio plugin for Claude supports collaboration with SMEs, meaning subject matter experts. Under the heading "SME Collaboration," Loopio's Claude Marketplace listing says users can coordinate work as a team by browsing their Loopio projects, reviewing questions and entries, and coordinating workloads across the team. Loopio itself is described there as an AI-powered RFP (request for proposal) and proposal response platform.